The google-ads-daily-ops skill is one of nine in HireOtto Marketing Skills, a plugin in the Claude marketplace. It checks four things in Google Ads: delivery interruptions, spend changes, serving diagnostics and shared-budget pacing. The skill is meant for operational reviews that cover a day or another short period.